**The `setup` service in the MCP Tunnels Compose file**

`setup` is the one-time provisioning service in the reference `docker-compose.yaml` for MCP Tunnels (private beta). It sits in the `setup` profile and is started with `docker compose run --rm setup`. The service uses the `mcp-gateway` image, receives the Tunnels API token as `API_TOKEN`, and mounts `./tunnel-data` at `/data`. Hardening options are omitted from this excerpt:

```yaml
setup:
  image: us-docker.pkg.dev/anthropic-public-registry/images/mcp-gateway@sha256:62ddf0897778c80997ca789189a8a0bd63df241659d661ff9d5b0e06b5ee1dcd
  entrypoint: ["/setup"]
  command:
    - init
    - --api-url=https://api.anthropic.com
    - --output=dir:/data
    - --token-version=1
  environment:
    - API_TOKEN
  volumes:
    - ./tunnel-data:/data
  profiles: ["setup"]
```

Revoke the API token once setup is done.